A researcher is comparing how one specific model handles a set of refactoring tasks in Claude Code. Midway through she notices `Switched to <fallback> because <model> is not available`, which means some results came from a model she wasn't measuring. She would rather see an error than get an answer from a substitute.

Claude Code can switch models when the provider refuses the chosen one for her account, even with no backup list configured. Making the request fail takes two steps. First, she sets:

```
CLAUDE_CODE_DISABLE_MODEL_ACCESS_FALLBACK=1
```

Second, she removes any fallback model chain she configured, meaning the `--fallback-model` flag on her command line and the `fallbackModel` array in her settings. Both steps belong together: the variable is set and the chain is gone. After that, a request for a model her account can't use fails instead of moving to another model.